Code that logs request IDs for Claude Platform on AWS has two values to consider per call. The first is the usual Claude API identifier, such as `req_018EeWyXxfu5pfWkrYcMdjWG`, delivered in the standard `request-id` header. The second is an AWS request ID that this platform sends alongside it. That extra AWS identifier arrives in the `x-amzn-requestid` header.